A leftover `ANTHROPIC_API_KEY` holds the Claude SDK and the `ant` CLI on the old key, even once a CLI sign-in or Workload Identity Federation is in place, because both tools stop looking for those methods when the variable is set. Unset it in every place your code runs. Then check which credential the CLI has picked up:

```bash
ant auth status
```